`enabled` on a connector object in the Claude Connectors API is the owner's on/off switch for that remote MCP server. It is tied to `tool_policies`, the array of per-tool permission ceilings: `enabled` is false exactly when that array contains a `*` entry (the connector-wide default) set to `blocked`. The API is in beta and available to Claude Enterprise organizations only.

```json
{
  "enabled": false,
  "tool_policies": [
    { "max_permission": "blocked", "tool_name": "*" }
  ]
}
```